**Q: I'm new to analytics. How is a metric supposed to be written up in a data skill made with Anthropic's data-context-extractor?**

Each metric gets its own heading and five fields. That format comes from the Key Metrics section of the template used by the data-context-extractor skill, in the data plugin of the anthropics/knowledge-work-plugins repository.

- **Definition** is a plain-English explanation of the metric.
- **Formula** is the exact calculation.
- **Source** identifies where the data lives, written as `[TABLE_NAME].[COLUMN_NAME]`.
- **Time grain** is daily, weekly or monthly.
- **Caveats** lists edge cases or gotchas.

The template spells out these fields under `[METRIC_1_NAME]` and marks `[METRIC_2_NAME]` with `[REPEAT FORMAT]`, so further metrics use the same five fields.